# Admin review checklist for a Claude Tag rollout

Claude Tag puts Claude in Slack channels and DMs. Each question below names a control and who holds it.

**What network access level does the environment use?** The environment is where a scope's sessions run. A new one starts at **Limited access**, so a documented set of package registries and developer hosts is reachable before anyone adds a domain. An admin checks or changes the level on the **Cloud environments** page of admin settings, at https://claude.ai/admin-settings.

**Is there a `*` among the allowed domains?** That entry is allow-all egress. Sessions can then send requests to any host on the ports listed in the entry, and those requests carry no credentials. It doesn't open everything: an Anthropic-hosted environment continues to block cloud metadata endpoints along with private and internal network addresses.

**Does any connector hold a personal login?** A connector stores the credential Claude uses in a connected tool. Each service should have a dedicated identity under your control, for example a native service account or a seat like `claude@yourcompany.example.com`. The benefit is twofold: the tool's logs show the agent's actions on their own, and access can be revoked without touching a person's account.

**Should members be able to DM Claude?** An Owner can turn off direct messages for the entire organization.

**Do results from personal connectors need a check before posting?** Members can allow Claude to use their personal connectors in a channel for their own tasks. Organizations on the Enterprise plan have an added control: an admin can require that the user review every result of such work before it posts.